**I'm writing our on-call runbook. What's the escalation rule for Claude on Google Cloud?**

For Claude Models on Google Cloud (Anthropic managed), the Claude API run by Anthropic and reached through your Google Cloud project, route by the type of problem. Two teams share the work:

* **Google Cloud Support** (https://cloud.google.com/support) takes your Google Cloud account, access, and billing.
* **Anthropic Support** (https://support.claude.com/en/articles/9015913-how-to-get-support) takes Claude itself, including models, API errors, and rate limits.

An engineer disputing a charge should therefore open a Google Cloud case, while an engineer hitting a rate limit should contact Anthropic. The first question in your runbook can be whether the issue concerns the account or concerns Claude.